A food-truck franchise has many automation identities on Claude Platform. Its audit script makes more round trips than the developer likes, so he considers asking for 500 entries at once.

The identities are Workload Identity Federation (WIF) service accounts, listed through the Claude Admin API. The page size is `limit`, which accepts 1 to 100 and defaults to 20, so 500 is out of range and 100 is the largest page. The same range applies to the federation-issuer and federation-rule lists. In Python, with an `org:admin` OAuth token:

```python
client = anthropic.Anthropic()

service_accounts = client.organization.service_accounts.list(limit=100)
```

One related list works differently. Fetching the workspaces of a federation rule with `GET /v1/organizations/federation_rules/{rule_id}/workspaces` returns the full set without pagination, so the script needs no paging logic for that call.